"Which of these limits are actually built in?" an IT manager asks while reading through Anthropic's plugin for wealth advisors. In Claude for Financial Advisors, the skills and agents are instructions, not code, and only some of the guardrails are structural. Two of them concern subagents, the helper agents that read material for a skill. The file-parsing subagents are allowlisted to read-only tools, meaning those are the only tools they are given. The connector-reading subagents, which pull data from connected third-party systems, are denied shell, file-write and web tools. The README says the remaining guardrails, such as advisor approval before any write, are enforced by the model following them and not by the runtime.